**We deploy our Claude Enterprise MCP tunnel with Kustomize under a custom install name. How do the leak response commands map to that?**

Installs that use Argo CD or `kubectl apply`, including Kustomize, follow the Helm instructions wherever the tool has none of its own. Unless a step says otherwise, Helm commands use `values.yaml` and the name `mcp-tunnel`, as in this check of the connect token Secret each pod reads:

```bash
kubectl -n mcp-tunnel get pods -l app.kubernetes.io/instance=mcp-tunnel,app.kubernetes.io/component=gateway \
  -o jsonpath='{..env[?(@.name=="TUNNEL_TOKEN")].valueFrom.secretKeyRef.name}'
```

An install with another install name uses that name in place of `mcp-tunnel` in each of its steps and commands, including those in linked procedures. Docker Compose installs work differently: their commands run in the install's deployment directory.